At a company that runs an online marketplace for used musical instruments, the week's work splits in two. One engineer needs example code to reproduce while trying out an idea with Claude. Another is planning a feature that real buyers and sellers will rely on, and wants thorough guidance on building it properly. They assume one link will serve both.

Claude Platform has a separate resource for each, because the two differ in kind.

The first engineer wants the Claude Cookbook (https://platform.claude.com/cookbook), a set of replicable code samples and implementations.

The second wants the Claude use case guides, which are in-depth production guides for building common use cases with Claude. Their overview is at https://platform.claude.com/docs/en/about-claude/use-case-guides/overview.

The choice follows from the need: sample code to reproduce points to the Cookbook, and depth on taking a common use case to production points to the use case guides.